Giving a Claude agent persistent memory, and afterwards turning its earlier transcripts into structured recall, is the hands-on work of one 45-minute Code with Claude session. The memory is wired on first. Dreaming comes second and is what participants use to consolidate those transcripts in a batch. The workshop that covers this sequence is titled "Agents that remember".